"When we identify issues or patterns, Anthropic listens and iterates," said one customer who tested Claude Opus 4.6 ahead of its public launch. He characterized early testers as "partners in development" rather than passive testers, and said they get to shape the future of tools their engineering organization will use. Anthropic's February 9, 2026 article credited these comments to Shopify Staff Engineer Paulo Arruda.